Some usage in a Claude Enterprise cost report has no tag value, so Python SDK code that looks up a cost code on a report `row` should fall back gracefully:

```python
cost_code = (row.group.tags or {}).get("claude_project", {}).get("cost_code")
```

The lookup follows the path `tags.claude_project.cost_code` in the row's `group` object, which also contains `claude_project_id`. Next to `group` sit the time bounds `starting_at` and `ending_at`, plus `cost` with its `currency`, `amount`, `list_amount`, and `requests` fields. Such rows make up the `data` list in the Usage and Cost Analytics API's beta cost report by claude.ai project and project tag.